A technical writer has an AI-drafted customer document in hand and cannot tell which sentences rest on published facts and which are the assistant's own spin.

Asking directly worked for Hema Thanki of Anthropic's product marketing team, according to Anthropic's August 28, 2026 article on Claude Tag, its product for tagging @Claude in Slack. After Claude drafted her feature collateral, she wrote:

"@Claude, is everything in this doc factual and correct?"

Claude split the document's claims into two groups: those verified against public documentation, and those that were its own framing. It flagged the second group for sign-off by the product lead. She then supplied two official resources with relevant information, and Claude rewrote one section so that it matched the approved wording in them.